**In Python I call `split(b"\n\n")` on the checkpoint and verify the first half. It always fails. What did I lose?**

One newline. A checkpoint from the Access Transparency transparency log (beta, `GET /v1/compliance/transparency_log/checkpoint`) is divided by a blank line. The signed note body is every byte ahead of that blank line, and the newline ending the body's last line counts. Your split removes it. With `raw` holding the response bytes:

```python
i = raw.index(b"\n\n")
body = raw[: i + 1]
signature_lines = raw[i + 2 :].decode("utf-8").splitlines()
```

What follows the blank line is one signature line for each key that signed. Each begins with an em dash (U+2014), then gives the origin (the log's name), and finishes with a base64 value. Expect that there can be more than one.